`medium` is what a Claude API request gets on Claude Haiku 5.5, Claude Sonnet 5.6 or Claude Opus 5.6 when the default is left in place, and `high` is what it gets on Claude Fable 5.2. No such value exists for the legacy Claude Haiku 4.5, where the setting is not supported. The setting in question is the effort parameter, used to steer how much a model with adaptive thinking decides to think.